The Speko plugin in the Claude marketplace exposes a group of tools for managing voice agents, all named with the `agents.` prefix. They include:

```
agents.create
agents.get
agents.delete
agents.deploy
agents.duplicate
agents.calls.list
agents.config_structure.get
agents.graph.get
agents.graph.replace
agents.apply_prompt_fix
agents.apply_stack_fix
```

These tools belong to Speko, a voice AI platform whose agents make and take phone calls, and they appear in the Tools list of its marketplace entry.